Both `mount_path` and `checkout` have defaults on a Claude Managed Agents (beta) `github_repository` resource. `mount_path` names the directory under `/workspace` that receives the clone and defaults to `/workspace/<repo-name>`. `checkout` selects a branch or commit and defaults to the repository's default branch. This Python entry omits both, so the default branch of `backend` is cloned into `/workspace/backend`:

```python
{
    "type": "github_repository",
    "url": "https://github.com/org/backend",
    "authorization_token": "ghp_your_github_token",
}
```